**Is there a link where I can view the trace of a Claude Managed Agents session? My API key isn't in the Default workspace, if that matters.**

It does matter. A session's trace lives at `https://platform.claude.com/workspaces/default/agents/sessions/<session ID>`, and the `default` segment applies to keys in the Default workspace. Since your key belongs to another workspace, put that workspace's ID in place of `default`.

With Anthropic's Go SDK, you can print the link right after `client.Beta.Sessions.New` returns, using `session.ID` as the last segment:

```go
fmt.Printf("Trace: https://platform.claude.com/workspaces/%s/agents/sessions/%s\n", workspaceID, session.ID)
```

In this snippet `workspaceID` is your own variable. Set it to your workspace ID, or to `"default"` for a key in the Default workspace.